# Worked example: reading usage, feedback and support settings

Suppose a call to the Claude Compliance API endpoint `GET /v1/compliance/organizations/{organization_id}/settings` returns these illustrative entries in its `settings` array.

```json
[
  {"name": "smart_reports_enabled", "value": false},
  {"name": "smart_reports_attribution_enabled", "value": true},
  {"name": "member_usage_dashboard_visible", "value": true},
  {"name": "member_usage_ring_enabled", "value": true},
  {"name": "product_feedback_enabled", "value": true},
  {"name": "support_contacts_enabled", "value": true},
  {"name": "support_contact_always_include_admins_owners", "value": false}
]
```

The first pair looks contradictory but is valid. Smart Reports, which show how the organization uses Claude, are off. Attribution ("Allow attribution to individual org members") can stay true because it also governs whether earlier reports show which member ran a session. Had it been false, a name could still appear in a report. Had it been missing, that could simply mean the API key was not created in this organization.

Members here can view their own spend broken down by product, model and skill ("Member analytics"). When they approach their own usage or spend limit, a ring in the chat and Cowork message box shows the portion used; that setting does not extend to the mobile apps.

Feedback is permitted: members may share product feedback with Anthropic and receive user research invitations. The admin label is "Product feedback and research" in Claude Team and Enterprise and "Product feedback" in the Claude Console. Another cause, such as a customer-managed encryption key, can still block feedback. Rating Claude's responses is a separate matter, reported by `claude_ai_feedback_collection_enabled`.

Finally, designated members can contact Anthropic's support team when the AI support agent cannot help ("Message the Anthropic team"), but admins and owners are not automatically in that group, since "Always include admins and owners" is false.